If you would rather configure MCP tunnel initialization through the environment than on the command line, two `setup init` inputs allow it. The mandatory Claude API base URL, normally given with `--api-url`, can be placed in `API_URL`. The ID of an existing tunnel, an optional value normally given with `--tunnel-id`, can be placed in `TUNNEL_ID`. This applies to the setup component for MCP tunnels on Claude Platform, currently a research preview.